Open mismatches and placeholders (stand-in records for missing activities or attestations) get closed without review in one situation of the Compliance API's daily Security posture check, and the closure can be undone. You go on calling the Security posture endpoint for the organization, and a later 200 reopens everything you resolved. The situation is a run of several consecutive 404s for an organization that used to return a 200, and the handling applies whatever made the organization stop answering.